**Troubleshooting local work in anthropic-sdk-ruby**

The CLAUDE.md guide of the Anthropic SDK for Ruby explains several symptoms that contributors meet.

**Type checking passes locally but fails in CI.** Lint consists of rubocop, `steep check` (for RBS signatures) and the Sorbet type checker. CI's Sorbet step type-checks the examples on top of `rbi/`, while a bare `bundle exec srb tc` never looks at `examples/`. That gap is how "green locally, red in CI" has happened. After touching an example, or any signature an example uses, run the CI form:

```
srb typecheck --dir examples
```

**Resource tests raise `APIConnectionError`.** The mock API server isn't running. Only the generated `ResourceTest` suites under `test/anthropic/resources/**` need it, on port 4010 or at `TEST_API_BASE_URL`. Helper, credentials, middleware and client tests run offline against WebMock, and so do two hand-written files inside that directory, `resources/messages/streaming_test.rb` and `resources/beta/messages/streaming_test.rb`.

**Bedrock/AWS unit tests fail on region, profile or credential lookup.** They read ambient AWS state from `AWS_*` variables and `~/.aws` profiles. Run them with `AWS_*` unset and with these settings:

```
AWS_CONFIG_FILE=/dev/null AWS_SHARED_CREDENTIALS_FILE=/dev/null
```

**Tests against real cloud providers do not run.** This is expected, since live tests run only with `ANTHROPIC_LIVE=1`.

**The pull request lists files you did not change.** The base is stale. Rebase onto the current default branch (`main` on the public repo), which is also the branch that pull requests target. The `next` branch is reserved for release automation and takes neither pull requests nor pushes, because a commit arriving there outside the release flow breaks the sync.